An accuracy of 0.80 with 90 of 100 questions processed, at a pace of about 5 to 6 seconds per question, is what one recorded RAG (retrieval augmented generation) evaluation showed near its end. The figure was visible midway because accuracy is printed while the run progresses. Claude 3 Haiku wrote the answers and Claude 3.5 Sonnet graded them, so newer models should be expected to give other absolute numbers. The run is Level 3, summary indexing plus re-ranking, of the end-to-end evaluation in the Claude Cookbook RAG guide from July 2, 2024.